# Hooks quiz: Claude Code 2.1.323

Hooks are handlers that run at named points in Claude Code, such as `PreToolUse`. Each statement below is true or false for version 2.1.323, released November 12, 2026.

**"A `PreToolUse` hook that returns "allow" settles the call even if the permission check errors."**
False. The release made Claude Code decide such a call as if no hook had answered.

**"If a `PermissionRequest` hook rewrites the input and the check then fails, an unattended run has the call refused."**
True. Claude Code asks again when someone can respond, and refuses the call where nobody can answer.

**"In a cloud scheduled task, my own `PostToolUse` hook can swap out the plan that `ExitPlanMode` returns."**
False. A hook from the user's own settings lost that ability in cloud scheduled tasks.

**"A repository's settings can switch off my hooks in an untrusted VS Code folder."**
False. That was blocked, along with turning plugins on or off. Self-hosted runners under `--trust-workspace false` received the same protection.

**"A plugin's `tool.list` hook affects only the model's tools."**
False. The tools it adds or removes were made to apply to the model and every agent.

**"A mod can add a `$` noun through a namespace hook on `engine.create`."**
False. Namespace, `*` and negated hooks on that event were limited to observing; adding or withholding a `$` noun takes a hook on `engine.create` by name. `claude plugin validate` fails a mod whose hook departs from the one accepted form, while installed mods go on loading.